User profile events in the Claude API's organization webhooks beta, `user_profile.enforcement_action_opened` and `user_profile.enforcement_action_resolved`, are specified to be sent only after the profile shows the change. The profile you retrieve in response therefore reflects that change or a later one. Since events might arrive late or out of order, act on the profile's current state and not on arrival order. Delivery of these two events isn't live, so this rule guides how you build the handler.